**Q: Will the morning plant pulse leave me with a new dashboard every day?**

It won't. The morning-plant-pulse skill in Claude for Manufacturing keeps one Operations Command Center dashboard per site, with a 14 and 30 day trend. The first run creates it, and every later run updates that same dashboard, so nobody has to save over yesterday's page. To find the dashboard, the skill looks first for the stored URL, which is kept on the `## Dashboards` line of the Open work page. If that turns up nothing, it does an exact-title lookup. Only when neither finds the dashboard does the run create one.